A commercial counsel at a furniture manufacturer finds six confidentiality agreements in her inbox on Monday morning. She wants to know which are routine and which need real attention.

The triage-nda skill, in the Legal plugin of Anthropic's GitHub repository anthropics/knowledge-work-plugins, is built for this sorting. It rapidly screens an incoming non-disclosure agreement (NDA) against standard criteria and assigns a classification that decides where the document goes next. GREEN means standard approval, YELLOW means counsel review, and RED means full legal review.

She starts the skill with its command and gives an NDA file or the NDA's text as the argument:

```
/triage-nda
```

The skill assists with legal workflows but does not provide legal advice, so qualified legal professionals should review its analysis before anyone relies on it.